# Reference: where each value comes from in Idira SWA federation with Claude

Workload Identity Federation between Idira Secure Workload Access (SWA) and the Claude API relies on a federation issuer, which says where tokens come from, and a federation rule, which says which token gets access.

## Issuer URL

The Secrets Manager API supplies it. Request `https://<tenant>.secretsmgr.cyberark.cloud/api/swa/trust-domains/<trust-domain>` with two headers: `Authorization: Token token="$TOKEN"`, where `TOKEN` is a Secrets Manager access token, and `Accept: application/x.secretsmgr.v2+json`. Take `jwt.discovery_endpoints.oidc_discovery_url` and drop its `/.well-known/openid-configuration` ending.

## Federation issuer fields

These values are for tenant `acme` and trust domain `prod.example.com`.

| Field | Value |
| --- | --- |
| `name` | `swa-prod` |
| `issuer_url` | `https://acme.secretsmgr.cyberark.cloud/api/swa/trust-domains/prod.example.com` |
| `jwks` | `{ "type": "discovery" }` |

The `jwks` setting registers the issuer in `discovery` mode.

## Federation rule fields

| Field | Example value |
| --- | --- |
| `name` | `swa-prod-my-service-account` |
| `issuer_id` | `fdis_...` |
| `match.subject_prefix` | `spiffe://prod.example.com/k8s-nodegroup/ns/my-namespace/sa/my-service-account` |
| `match.audience` | `https://api.anthropic.com` |
| `target.type` | `service_account` |
| `target.service_account_id` | `svac_...` |
| `workspace_id` | `wrkspc_...` |
| `oauth_scope` | `workspace:developer` |
| `token_lifetime_seconds` | `600` |

The two `match` fields limit access to your workload. Although the first is named a prefix, give it the whole SPIFFE ID, the identity that SWA assigns, and pair it with the Anthropic audience. The `target` points to the Anthropic service account that the workload acts as. Use the same values whether you type them into the Claude Console wizard or send them to the Admin API.